A business school student is writing about founders who changed direction after attracting an audience they had not expected, and she needs an example from AI software.

Lovable's origin, as told in Anthropic's case study on the company, fits her topic. In early 2023, Anton Osika, now Lovable's CEO and co-founder, built a weekend side project to help developers move faster with AI. He posted it to GitHub as an open-source experiment. It went viral, but the people who came to use it weren't the developers he had built it for.

A few days later he woke up convinced that the future would not be one where only engineers look at code to build software. "It's going to be a completely new type of interface," he said. That morning, he and co-founder Fabian Hedin mapped out what became Lovable.